SEP-3392 (Final, created 2026-09-25) gave official Model Context Protocol (MCP) extensions predictable change points. SEP-2133 had let maintainers change an official extension whenever they chose and had required a new identifier for every breaking change. SEP-3392 instead lets a Stable extension change only with a new core protocol revision. It chose that moment because every MCP request declares a protocol revision, and SEP-2663 already defines extension behavior per protocol revision.